**Q: Of the four Claude Tag reply modes, which ones can be turned down for availability reasons, and what does that look like?**

Two of them can: `always_awake` and `thread`. The `always_awake` mode, which acts like `automatic` but doesn't stop reading the channel on its own, might not be available in a particular channel. The `thread` mode might be unavailable to your whole organization or to the specific channel.

Send either one as `reply_mode` to a channel where it isn't available and the Claude Tag API returns `400`. There's one exception: when the channel already stores that same mode, the request isn't refused on those grounds. The Claude Tag API is in beta (header `experimental-claude-tag-2026-10-21`) and open only to Claude Enterprise organizations.